A student building a homework-grading assistant adds a "No" button to the approval dialog. She wires it to return `{ behavior: "deny" }` and nothing more, and the object fails to match the type that her callback must return.

Her app runs on the TypeScript Agent SDK, whose `canUseTool` callback decides on tool calls that need a permission prompt by returning a `PermissionResult`. The deny form of that type has two required fields: `behavior: "deny"` and `message`, a string. Her object lacks `message`.

```typescript
canUseTool: async (toolName, input) => ({
  behavior: "deny",
  message: `The teacher rejected the call to ${toolName}.`
})
```

Three more fields may be added to a denial, and all are optional: `interrupt` (a boolean), `toolUseID` (a string) and `decisionClassification`, which picks the `source` value reported by the `tool_decision` event.